No separate set of retention rules has to be learned for strict tools once a developer knows the rules for structured outputs, Claude Platform's feature for schema-following responses. In both cases the JSON schema alone is cached, for as long as 24 hours after its most recent use, while neither the prompt nor Claude's output is stored, and Covered Models come with restrictions. The two features share a grammar pipeline. These qualified zero data retention (ZDR) terms therefore extend to strict tool use, which is set with `strict: true` on tools.